**GreyMatter shop here. Can we get Claude logs in it?**

Yes, for Claude Enterprise. The ReliaQuest GreyMatter platform integrates with the Claude Compliance API, which security platforms use to monitor Claude activity, and brings Claude Enterprise activity data into GreyMatter. Security and IT teams get visibility into the activity logs so they can detect threats or unwanted behavior.

Setup starts on the Claude side. Your organization's Primary Owner enables the Compliance API from Organization settings > API, and a key is created there with "+Create key" under Keys. You then connect your instance by following the ReliaQuest setup guide.